`google/auth` in PHP and `googleauth` in Ruby are the Google auth libraries installed alongside the Anthropic SDK for Claude Models on Google Cloud (Anthropic managed). For PHP, run `composer require anthropic-ai/sdk google/auth`:

```php
use Anthropic\GoogleCloud\Client;

$client = new Client();
```

For Ruby, run `gem install anthropic googleauth`:

```ruby
client = Anthropic::GoogleCloudClient.new
```

The clients in both languages are in beta.